To keep an investigator's financial ties from compromising trial data, a sponsor can step up monitoring, have the data verified independently, remove the investigator from the study, or disclose the conflict to the institutional review board (IRB) and in publications. These options follow a sponsor review of disclosures and, where a potential conflict of interest turns up, an assessment of its possible effect on data integrity. The IRB may approve after review or ask for more mitigation. This is the conflict management process in Anthropic's clinical-trial-protocol skill, found in the life-sciences repository.